**Could someone sketch a minimal Python module that preloads Claude's system prompt and then answers users?**

With the Anthropic Python SDK, define the system prompt once, with a prompt cache breakpoint (`cache_control`) on its text block, and pass it to two functions. `prewarm_cache()` sends `max_tokens=0` and a placeholder message, which writes the cache without generating output. `respond()` sends the user's text with `max_tokens=1024`. Read the answer from blocks whose `type` is `"text"`, and repeat the pre-warm at least every 5 minutes on the default cache.

```python
client = anthropic.Anthropic()

SYSTEM_PROMPT = [
    {
        "type": "text",
        "text": "You are a tutor for database design...",
        "cache_control": {"type": "ephemeral"},
    }
]


def prewarm_cache() -> None:
    client.messages.create(
        model="claude-opus-5-6",
        max_tokens=0,
        system=SYSTEM_PROMPT,
        messages=[{"role": "user", "content": "warmup"}],
    )


def respond(user_message: str) -> anthropic.types.Message:
    return client.messages.create(
        model="claude-opus-5-6",
        max_tokens=1024,
        system=SYSTEM_PROMPT,
        messages=[{"role": "user", "content": user_message}],
    )


prewarm_cache()

response = respond("What is a foreign key?")
for block in response.content:
    if block.type == "text":
        print(block.text)
```